**Q: Our team runs Claude Code through Amazon Bedrock. A colleague says that `CLAUDE_CODE_SYNC_SKILLS=1` forces claude.ai skills to sync in any setup. Will that work for us?**

It won't. Some Claude Code terminal sessions don't sync the skills from a claude.ai account whether or not `CLAUDE_CODE_SYNC_SKILLS` is set, and a session on a third-party provider such as Amazon Bedrock is one of them. The variable also can't enable syncing in these sessions:

* A Claude apps gateway session
* A session with `CLAUDE_CODE_DISABLE_NONESSENTIAL_TRAFFIC` set
* A session in bare mode
* A session started with `--safe-mode`

On a machine that hasn't synced your skills before, setting the variable to `1` makes a non-interactive run wait for the skill list before it answers. It doesn't lift these exclusions.